At a manufacturing firm, workers log in to company systems with short IDs, and an identity engineer reused that ID field as the "email" when connecting Claude. Provisioned seats and sign-ins then failed to line up.

Claude matches SSO logins to seats by email, as an exact string, so the engineer needs a real email attribute on both sides. In PingOne, the recommended source for SCIM provisioning and for SAML/OIDC sign-in is `email`, shown as Email Address. PingOne's `username` is the default login identifier and may differ from the email, so a SCIM mapping that uses it should be switched to Email Address. In PingFederate backed by LDAP, the right source is the `mail` attribute. `sAMAccountName` and `uid` may hold an employee ID or short username and are sometimes mapped to email by mistake. This concerns Enterprise plans and Console organizations using SCIM.